Omar keeps all his repositories under one work folder and accepted Claude Code's trust dialog for that folder long ago. In a newly cloned project inside it, the MCP server from `.mcp.json` connects, but the script that should generate its login headers never runs.

The script is a `headersHelper`, and Claude Code executes it as an arbitrary shell command. For that reason, when a server is in a project `.mcp.json` or at local scope, Claude Code runs the helper only after the user accepts the trust dialog for the project directory the server is declared in. Trust given to a parent folder doesn't count, which explains Omar's case. The automatic trust that a `claude -p` or SDK session gets for hooks in settings files doesn't count either.

Omar needs to accept the trust dialog for the cloned project's own directory, after which Claude Code runs the helper on each connection.